A `tool_result` block carries the outcome of a tool call back to Claude. Under `BetaToolRunner`, the beta tool runner in the Claude API's Go SDK, an error returned by a handler's approval gate is delivered as a `tool_result` with `is_error: true`. Since the gate returns before the handler reaches its action, the action never executes. With the line below, Claude is told of the denial and no email goes out:

```go
return anthropic.BetaToolResultBlockParamContentUnion{}, fmt.Errorf("denied by the user: %s", input.To)
```